**Q: A session that openshell-policy refused because of a stop seems frozen on the Managed Agents side. What happened to it?**

Refusal has a cost at the Claude Managed Agents API. When the dispatcher in the openshell-policy reference (anthropics/claude-quickstarts) refuses a session that a stop covers, the poller asks for a graceful stop of that session's work item. No worker is left to finish the graceful stop, so the item stays `stopping`. The session, meanwhile, stays parked on the tool call it was refused on. Waiting did not clear this in the project's testing, where nothing queued the session again within nine minutes. `agentpolicy resume` is the command that releases such sessions when the stop is lifted.